`prompt` and `prompt_file` are the two inputs through which the Claude Code Base Action, a GitHub Action for running Claude Code in workflows, receives its prompt. `prompt` carries the text itself, while `prompt_file` gives the path to a file that contains it. Exactly one must be provided; a step may not set both. A step with a direct prompt looks like this:

```yaml
- name: Run Claude Code with direct prompt
  uses: anthropics/claude-code-base-action@beta
  with:
    prompt: "Your prompt here"
    claude_args: '--allowedTools "Bash(git:*),Read,Glob,Grep"'
    anthropic_api_key: ${{ secrets.ANTHROPIC_API_KEY }}
```